**When an existing skill gets its first scan**

Skills and plugins already saved on a device remain unscanned after an administrator enables scanning. Their first scan happens when the user next saves them. Returning to a previous version is not treated as such a save, so a user who picks **Roll back** gets the earlier version without a scan. Administrators of Claude Desktop on third-party (3P) should count both cases among the things that skill scanning leaves out.